# Pairing session: a first look at a tunnel client's log on Docker Compose

*Noor has just routed a Claude Enterprise MCP tunnel through the company's HTTP forward proxy. The stack runs on Docker Compose, and Elias is reviewing over her shoulder.*

**Noor:** The change is applied. How do I know Anthropic is letting us in?

**Elias:** Look at the log of the tunnel client, the part of the stack that connects to Anthropic. Move into this install's deployment directory first, since that's where the command is run.

```bash
docker compose logs tunnel-client | grep -E "relay authenticated|at capacity"
```

**Noor:** I get a few lines with `relay authenticated`. What do they prove?

**Elias:** That Anthropic accepted the connect token, which is one of the tunnel's tokens. That phrase is the thing you search for after a forward proxy setup.

**Noor:** So seeing it is a pass?

**Elias:** Read the lines themselves. They have to list our route names.

**Noor:** They do. Why does the filter also include `at capacity`? Nothing matched it.

**Elias:** Nothing should. The log passes on two conditions: route names on the authenticated lines, and zero `at capacity` lines. Putting both phrases in one filter shows you both at once. The Helm installs use a different command to fetch the log, but the filter and those two conditions are identical.

**Noor:** Then I'll mark the tunnel as verified.

**Elias:** Hold off. The log check is followed by a test of the tunnel with a tool call. Make that call, then update the ticket.